**Three chores a brewery's backend no longer has to write**

Tank levels at a craft brewery live in a local database, and a Claude Managed Agents session asks for them through a custom tool, meaning a function that the brewery's Go code executes. The developer's sketch has one part that spots each request and runs the query, another that posts the answer, and a third that recovers when the connection drops.

The Go SDK's session tool runner covers all three for custom tools: it runs the allowed calls, sends their results to the session, and reconnects by itself.

```go
runner := client.Beta.Sessions.Events.NewToolRunner(runCtx, session.ID, anthropic.SessionToolRunnerOptions{
    Tools: []anthropic.BetaTool{tankLevels},
})
defer runner.Close()
```

Here `runCtx` is a cancellable context and `tankLevels` is the brewery's tool. Confirmations and the agent's messages remain the job of the app's own event loop. Stay on the latest SDK, since an older runner can run a denied call.